A crossword-clue database already finds related clues by meaning, using a key that its owner obtained on Voyage AI's own platform. The examples he now reads all send requests to `ai.mongodb.com` with a key made in MongoDB Atlas, and he wants to know which instructions apply to him.

Voyage AI by MongoDB is a third-party provider of embeddings, numerical representations of text for measuring semantic similarity, and Anthropic has no such model of its own. The setup in Claude Platform's embeddings guide assumes a model API key from Atlas.

For an application holding a Voyage AI platform key instead, the place to start is MongoDB's guide "Migrate your applications to use the Atlas Embedding and Reranking API", at https://www.mongodb.com/docs/voyageai/tutorials/migrate-to-atlas/ in the MongoDB documentation.